Rafael, who manages a small marketing site, followed a coworker's instructions to let Claude Code work in his browser on a Windows desktop. The coworker said a tab would pop up asking him to link things together, but nothing ever opened.

An old release may be the cause. On the first install of Claude Code's Chrome integration, Claude Code opens a browser tab prompting the user to connect the Claude in Chrome extension. Before Claude Code v2.1.211, that tab could fail to open on Windows. Rafael can check his version in a shell:

```bash
claude --version
```

If the setup pages fail to open, the fix is to update Claude Code. The tab appears only on that first install; Claude Code doesn't reopen it when a later session rewrites the configuration file.